**Case study: a first week with OpenTelemetry on a Claude API application**

Marta's team wanted traces for a support-ticket summarizer built on the Claude API. Claude Platform has two forms of OpenTelemetry tracing, SDK tracing and API tracing, and nobody on the team knew which one they needed.

On Monday she read the overview at `https://platform.claude.com/docs/en/manage-claude/opentelemetry.md`, which sets the coverage of SDK tracing against the coverage of API tracing. She showed its example traces to the team, and noted its sections on content modes and limits and on token counting rules for later.

Tuesday went to estimating SDK tracing. The work had a clear shape: run the install command for the application's language, then set up a tracer provider. Settings come as SDK options and as environment variables. All of it was at `https://platform.claude.com/docs/en/manage-claude/opentelemetry/sdk.md`.

Her colleague Jun estimated API tracing on Wednesday from `https://platform.claude.com/docs/en/manage-claude/opentelemetry/api.md`. His list read differently: add a destination, select workspaces, and understand `traceparent` propagation. He also wrote down the delivery rules, the limits and the delivery errors that the page describes, since the on-call rotation would want them.

By Thursday the team was drafting trace queries, and Marta caught herself guessing at an attribute name. She replaced the guess with a lookup in the span reference, `https://platform.claude.com/docs/en/api/opentelemetry/spans.md`, where each span's name, its parent and child spans, and its attributes are listed.